Consultation input in Claude Managed Agents (beta) is composed by the platform, so the agent sends nothing itself when it consults its advisor, the model that gives the primary thread strategic guidance. As a result, the session's event stream contains no `agent.thread_message_sent` event for a consultation. The event type does turn up elsewhere: list the advisor thread's own events and you'll find an `agent.thread_message_sent` event there that holds the advice. Advisor models aren't available on Amazon Bedrock.